**Waiting for the Zoom Campaign SDK before calling `show()`**

To hold back `window.zoomCampaignSdk.show()` until the Zoom Contact Center web Campaign SDK signals that it is ready, a page can place the call inside a handler for the `zoomCampaignSdk:ready` event, attached with `window.addEventListener`. A guard at the top of the handler exits when `window.zoomCampaignSdk` does not exist, so `show()` runs only when the object is there.

```javascript
window.addEventListener("zoomCampaignSdk:ready", () => {
  if (!window.zoomCampaignSdk) return;
  window.zoomCampaignSdk.show();
});
```

Claude's partner-built Zoom plugin, in the anthropics/knowledge-work-plugins repository, gives this pattern the title "Campaign SDK Ready Gate".